# Glossary for structured outputs on Claude Mythos Preview

These entries hold for Claude Mythos Preview and for every model with a version number of 5.5 or lower, such as Claude Haiku 5.5 and Claude Fable 5.2.

**Grammar.** The form into which the Claude API compiles a structured outputs schema. Every schema gets one.

**First request latency.** The additional wait the first time a specific schema is used, while its grammar compiles. Later requests with that schema are much faster because the API reuses the cached grammar.

**Cache invalidation.** The point at which a cached grammar stops being valid for a request. It has two triggers. One is any change to the structure of the JSON schema. The other concerns requests that use structured outputs together with tool use, where changing the set of tools has the same effect.

**Grammar state.** This state resets between the sections of a response. As a result, when a request to Claude Mythos Preview uses thinking, the schema places no constraint on the thinking.

**Later model.** A model later than Claude 5.5. Several structured outputs behaviors differ on these models, so it matters which group serves a request.

**Model alias.** One kind of value for the `model` parameter. An alias doesn't carry a request that has a schema from an earlier model to a later one.

**`fallbacks: "default"`.** A server-side fallback setting. Like an alias, it leaves a request with a schema among the earlier models and doesn't move it to a later model.